**Q: My GKE cluster was upgraded, and now `helm upgrade` on my `cma-sandboxes` release dies with `no matches for kind "SandboxTemplate"`. What happened?**

GKE most likely removed the `v1alpha1` Agent Sandbox API before your release was moved to `v1beta1`. The `cma-sandboxes` Helm chart runs the self-hosted sandboxes of Claude Managed Agents on Kubernetes through the Agent Sandbox controller, and GKE 1.37.2-gke.1325000 removes `v1alpha1`. Confirm it by listing what the cluster serves:

```sh
kubectl api-versions | grep agents.x-k8s.io
```

In this situation the command prints `v1beta1` alone, and `helm upgrade` stops with exactly the error you quoted. An ordinary upgrade will not get past it. The fix is a recovery reinstall that deletes the SandboxTemplate, the SandboxWarmPool and Helm's history of the release, then runs `helm install` again. Start that recovery only once the command no longer prints `v1alpha1`.